A fantasy-football advice app's new bucket has never passed the connection test, and its roles carry names like `anthropic-efs-ingest`. The developer considers renaming them by hand.

Changing the roles won't make **Test setup** pass. In customer-owned storage on Amazon S3 for Enterprise Frontier Safeguards (EFS, in beta), fixed role names on such a bucket point to an earlier setup file, and Anthropic doesn't accept a new bucket with them. Start over:

1. Delete the storage destination in the Claude Console.
2. Run **Connect storage** again with a new bucket name, using the file or values that the dialog gives you. With Terraform, work in a new folder and don't apply in the earlier one.
3. Remove the earlier roles afterward, only if no other bucket uses them. Then you can delete the unused bucket.